**`client.beta.messages.create` with the advisor tool (Python SDK)**

The Python SDK reaches the beta advisor tool through `client.beta.messages.create`. Two `model` fields appear. The top-level one names the executor, the faster model that does the task, and the one inside the tool names the higher-intelligence advisor it consults. `betas` carries `advisor-tool-2026-03-01`.

```python
import anthropic

client = anthropic.Anthropic()

response = client.beta.messages.create(
    model="claude-sonnet-5",
    max_tokens=16000,
    betas=["advisor-tool-2026-03-01"],
    tools=[
        {
            "type": "advisor_20260301",
            "name": "advisor",
            "model": "claude-opus-5-6",
        }
    ],
    messages=[{"role": "user", "content": "Write a rate limiter in Rust with tests."}],
)

print(response)
```

This advisor's advice is encrypted, so the application can't read it.